**Q: I'm new to testing Claude Code plugins. My eval printed "ended on an API error and scored 0 without grading". Did my plugin fail the graders?**

The graders never judged those runs. This stderr warning from `claude plugin eval` means the API answered the last request of at least one run with an HTTP error, such as a rate limit or a plan usage limit. Such a run scores 0 and carries no grader results.

The warning also affects the exit code. The command exits non-zero whatever the scores are and whatever `--threshold` (the score each case must reach) is set to, so lowering the threshold won't make it pass. This applies from Claude Code v2.1.299. Before that version, such a run was graded on what it had produced.